Preventing performance issues is the reason to keep a virtual display at 1920x1080 or below when Claude operates it through screenshots. Smaller sizes are the suggested starting points. A general desktop task suits 1280x720 or 1024x768, while work in a web application suits 1366x768 or 1280x800. Higher resolutions remain possible on the condition that coordinate scaling is accurate. These are the resolution guidelines for the computer use tool on the Claude API, which gives Claude screenshot, mouse and keyboard control.